Months ago, Jonas added his team's issue tracker to Claude Code by configuring its MCP (Model Context Protocol) server on his laptop. Later he connected the same tracker in claude.ai. He now has one service set up in two places and isn't sure whether he must delete one, or which setup Claude Code uses.

Claude Code resolves this itself. Version 2.1.84 (March 26, 2026) began deduplicating MCP servers that are configured both locally and via claude.ai connectors, and the local config wins. On that version or later, Jonas gets the tracker once, using the configuration on his laptop. When he needs to change how Claude Code reaches the tracker, the local config is the one to edit, because it takes precedence over the claude.ai connector for the same server.